**When the developer portal flags a connector's tools**

An author submitting an MCP server to Claude's Connectors Directory may see the developer portal flag some of the server's tools. The portal does this for tools that lack required annotations, which are a requirement for all connectors in the directory. The fix is to go through the tools one by one and give each a `title` plus the applicable hint, either `readOnlyHint` or `destructiveHint`.